A freelance developer is handed a client's half-finished Zoom integration and wants to know whether the list of AI Companion calls inside a Claude plugin can be trusted or was typed up from memory. The plugin is the Zoom plugin in Anthropic's knowledge-work-plugins GitHub repository, found under `partner-built/zoom-plugin`. Its rest-api skill contains a reference file, `ai-companion.md`, which describes itself as the "Authoritative endpoint inventory for AI Companion." An endpoint inventory is a list of the HTTP methods and URL paths that an API accepts.

The file explains where its list comes from. It mirrors the official Zoom API Hub OpenAPI document for the AI Companion product area, and its methods and paths are generated from that document's `paths` object. The developer can open it at `partner-built/zoom-plugin/skills/rest-api/references/ai-companion.md`.